**How to handle a case that won't close (math-olympiad, step 5b)**

A proof by cases sometimes has one branch that proves easily and another that resists. The math-olympiad skill in anthropics/claude-plugins-official advises stepping back at that point, before grinding through the hard branch.

1. Ask whether some route makes the case split disappear.
2. Look at the hard case's hypothesis. It often implies something strong about an intermediate object that has not been examined yet.
3. Use that implication directly in place of the original chain of argument.

When stuck on the hard case, which the skill calls case B, run three checks on the function f being studied:

- What does case B's hypothesis imply about f at other inputs?
- Is there a different pair (a,b) to plug into the governing equation?
- Are you proving too much? A cleaner contradiction needs less machinery.

The skill gives a concrete shape. The goal is f(n) ≤ cn for a constrained function f, and the case split is on a prime p dividing f(n). One branch closes by index arguments in (ℤ/p^e)*. The other has the same group structure, but its arithmetic produces no contradiction. Plugging the hypothesis "p | f(n)" back into the governing equation implies f(p) = p itself. With that value known, a Fermat+Dirichlet argument kills both branches in three lines. The split was a detour, since it divided on a variable that takes a known value under the hypothesis.

The skill counts this as a gain for the later presentation pass too, because the split-free proof is both shorter and more general.